**Tests that stay green while the HTTP behaviour is broken**

Some tests go on passing after the requests an SDK sends have broken, so they fail to catch the regression. CLAUDE.md, the contributor guide in anthropics/anthropic-sdk-python, attributes this problem to two habits and prohibits both. One habit is calling the SDK's private methods instead of its public API. The other is building the test on `MagicMock`. Contributors to the Anthropic SDK for Python are expected to assert on the wire request and headers instead.